**Claude Agent SDK: what an app inherits from the Claude Code runtime**

The Claude Agent SDK runs on the same runtime as Claude Code. An application ported to it from the OpenAI Agents SDK therefore gains four things. It gets the built-in `Read`, `Edit`, `Bash` and `Grep` tools. It gets a layered permission system, which gates what the agent can touch. Prompt caching is automatic. The application also has direct access to the event stream, which it can use to stream progress or to intercept the agent in the middle of a run.